Running a session against a particular agent version in the Claude Managed Agents beta means passing an object with `type`, `id` and `version`. Passing only the ID as a string selects the latest version instead. Either value goes in the `agent` field, which is mandatory in the CreateSession body along with `environment_id`. This request picks version 4:

```json
{
  "agent": { "type": "agent", "id": "agent_abc123", "version": 4 },
  "environment_id": "env_abc123"
}
```